**Q: I'm assuming the Compose file from `/create-docker-mcp-tunnel` is meant for trying things out and isn't a locked-down deployment. Fair?**

Yes, that's how it is intended. The command in the mcp-tunnels plugin keeps its Docker Compose setup for the Anthropic MCP tunnel minimal so that local testing is fast. When someone wants a hardened deployment on a single host, the command points them to the "Deploy with Docker Compose" documentation instead.

The hardening measures it names for that setup are a non-root user, a read-only root filesystem, `cap_drop: ALL`, and `no-new-privileges`. The quickstart's Compose services do not include those settings.